`handleConnectionChange` is the handler that the React example in the Zoom plugin's Component View skill attaches to the `connection-change` event of Zoom Meeting SDK Web Component View, the embeddable meeting UI. It reads `payload.state` and updates the component's joined state: true for `'Connected'`, false for `'Closed'`. The event can also report `'Connecting'` and `'Reconnecting'`, and the handler leaves the state untouched for those.

```tsx
const handleConnectionChange = (payload: any) => {
  if (payload.state === 'Connected') {
    setIsJoined(true);
  } else if (payload.state === 'Closed') {
    setIsJoined(false);
  }
};
```